Every `F<n>.md` note from the Claude Security plugin for Claude Code, whether its finding received a patch or was declined, lists the attack paths that the fresh reviewer reported. Each path appears under its kind. The kinds are `opened` (by the change), `still_reachable` (the finding's exploit, by another route) and `set_aside` (pre-existing and unrelated to the finding). A set-aside path is marked as not addressed by this unit.